Fish keepers ask an aquarium stocking planner which species can share a tank, and a meter shows how far Claude Sonnet 5.6 has reasoned. The meter never climbs steadily, because the Python code overwrites it with each new number, and it sometimes raises a type error.

With the `thinking-token-count-2026-05-13` beta header, the Claude API puts `estimated_tokens` on `thinking_delta` stream events. A value covers only the approximate reasoning tokens since the previous estimate, so the values must be summed. An event with no estimate carries `null`, which explains the error.

```python
def add_estimate(total, event):
    delta = event.get("delta", {})
    if delta.get("type") == "thinking_delta":
        total += delta.get("estimated_tokens") or 0
    return total
```

The function takes each parsed event. Estimates are irregularly spaced, so a meter that holds still isn't evidence of a stalled response. Models other than Claude Opus 5.6 and Claude Sonnet 5.6 send no estimates with `display: "summarized"`. Billed counts come from `usage`.